**Cleaning up and preventing rogue free Claude accounts**

During a OneLogin email mismatch between SSO and SCIM provisioning, some people may have ended up creating free personal Claude accounts by accident, if organization creation was unrestricted at the time. These are known as rogue free accounts, and removing them takes a request to Anthropic Support. To keep it from happening again, an admin of the Enterprise plan or Console organization opens Identity and access settings and turns on "Restrict organization creation."